Anthropic's Business Associate Agreement (BAA), the agreement behind HIPAA readiness on the Claude API, treats certain fields as ones not expected to contain protected health information (PHI). There are four kinds: workspace names, user information (name, email, and phone number), billing data, and support tickets. By contrast, PHI in the Claude API typically appears in message content, in attached files, and in file names or metadata associated with message content.